**I've always authenticated Claude requests with an API key. Do I do the same when deleting a memory store on Amazon Bedrock?**

Anthropic's example for the beta Delete a Memory Store endpoint on Amazon Bedrock uses AWS credentials instead, signing the request with AWS Signature Version 4 (SigV4). In curl, three options do that work:

```bash
--aws-sigv4 "aws:amz:$AWS_REGION:bedrock" \
--user "$AWS_ACCESS_KEY_ID:$AWS_SECRET_ACCESS_KEY" \
-H "x-amz-security-token: $AWS_SESSION_TOKEN"
```

The `--aws-sigv4` value names your region and `bedrock`. The `--user` option carries the access key ID and secret access key, joined by a colon. The session token travels in the `x-amz-security-token` header. Add these to `DELETE /anthropic/v1/memory_stores/{memory_store_id}`, a call whose effect is irreversible.